The `breakdown-diagnosis` skill in Claude for Manufacturing tells Claude to find the plant setup first. From the task's own folder, and never by using `cd` to enter the plugin, Claude is to run:

```
python3 -I <this skill's folder>/../../shared/scripts/plant_setup.py find
```

It should then do the `setup_page_first` step that the script gives, read the profile at `profile_path`, and read any rate at `rates_path`, as laid out in `../../shared/replies.md`.